Browsing the files of a contracts plugin, a legal operations manager finds instructions for reviewing supplier agreements and wonders how his colleagues are supposed to start them. The answer is that nobody calls them directly. In the commercial-legal plugin of Anthropic's anthropics/claude-for-legal repository, the vendor-agreement-review skill carries these lines in its front matter:

```yaml
name: vendor-agreement-review
user-invocable: false
```

The setting `user-invocable: false` means a user does not invoke the skill by name. Its description labels it a reference, and it is loaded by `/commercial-legal:review` when a vendor MSA (master services agreement), services agreement or similar document is detected. His colleagues should therefore run `/commercial-legal:review` on the contract, and that command brings in the vendor-agreement-review instructions when the document is one of those types.